When a Word document needs many redline edits, Claude has to decide which ones belong together. One option collects edits from the same part of the document, such as "Definitions" or "Termination clause". Another gathers edits of one kind, like date changes or party name updates. A third handles easy text swaps before structural work, and a fourth moves through nearby pages, such as "Changes on pages 1-3". These groupings are suggestions from the docx skill in the resume-generator demo of anthropics/claude-agent-sdk-demos.